**Console retirement steps for customer-owned storage**

The Claude Console procedure for ending use of a customer-owned Amazon S3 bucket in Enterprise Frontier Safeguards (EFS, in beta) has three steps, and their order is fixed. First, take the bucket off every workspace that uses it. Second, keep the bucket and Anthropic's access to it while its status under **Storage destinations** reads **Draining**. Third, remove Anthropic's access by removing the bucket's IAM roles. The roles are the last thing to go.